**Q: I'm the engineer who'd have to build our side of Claude's inference hooks. What actually happens, in order, when an employee sends a prompt?**

Once inference hooks are turned on for your Claude Enterprise organization, the sequence is:

1. Before generating anything, Claude sends the prompt to a server that your organization hosts.
2. Your server checks the prompt against your policy.
3. Your server answers allow or deny.
4. Claude, which has been waiting for that answer, continues only at this point.

This happens for every prompt. The exception is failure: when your server is unreachable, returns an error, or doesn't respond in time, the "Failure handling" setting takes over, and its default lets the request go ahead unchecked.